**How to Use the Carbone Skill with Claude**

The Carbone Skill is the official reference for Carbone, a declarative templating language, and it is listed in the Claude plugin marketplace. These steps follow what its listing describes.

1. **Ask about Carbone templates or document generation.** With the skill installed, a request on either topic activates it automatically.

2. **Describe the template or the question.** The listing suggests four prompts to try:
   - "Create a Carbone DOCX invoice template with line item loops and a total"
   - "How do I use conditional formatting in a Carbone XLSX template?"
   - "Add date and currency formatters to this Carbone template"
   - "Design a Carbone PPTX template that loops over slides with dynamic images."

3. **Learn to recognize the tag forms.** In Carbone syntax, a data tag is written as `{d.path}` and a complement tag as `{c.path}`. The skill covers both, together with aliases, i18n translations and in-template options. Its stated purpose, according to the listing, is to keep Claude from making up Carbone syntax or mixing it up with other templating languages such as Mustache or Handlebars.

4. **Pair it with the Carbone MCP server for rendering.** When the skill and that server are used together, Claude can also render templates via the Carbone API.